**Q: We're on Amazon Bedrock, so I need AWS access keys to use Claude in PowerPoint, right? Nobody has given me any.**

You don't need them. With Bedrock direct, the connection path in which Claude for Microsoft 365 calls Amazon Bedrock without a gateway, you launch the Claude add-in and sign in with your Microsoft work account. The add-in takes your Microsoft Entra ID token and uses it to assume the AWS role that your admin configured. It then calls Amazon Bedrock under that role. No separate AWS credentials are involved on your side, and the steps are the same in Excel, PowerPoint, Word, and Outlook.